A process engineer scrolls through a spreadsheet of bore diameters and thinks the numbers creep upward over the week. Tomorrow he presents to the quality manager, and he wonders whether his impression will hold up.

The root-cause-capa skill in the Claude for Manufacturing plugin does not accept such an impression. The first of its two governing rules is "Compute, do not eyeball." Control limits, run rules and group comparisons are calculated in code, and the skill interprets the computed result.

The skill gives a practical reason. A claim that a process "was drifting," asserted from looking at a data file, is the first thing a quality manager will test and the fastest way to lose the room. For the engineer's diameters, the skill has Claude check drift against computed control limits and run rules and print every figure from that computation.